`subject_prefix` in an Anthropic Workload Identity Federation rule is matched against a workload's SPIFFE ID. Operators define their own SPIFFE path conventions, so the value should follow the scheme in your registration entries. One common scheme is `spiffe://<trust-domain>/ns/<namespace>/sa/<service-account>`, which the `ClusterSPIFFEID` resource in spire-controller-manager emits by default. Another is `spiffe://<trust-domain>/host/<hostname>/<service>`, used for VM and bare-metal workloads.